**Sequence of a `/matter-intake` Run**

The `/matter-intake` skill, part of the litigation-legal plugin in Anthropic's claude-for-legal GitHub repository, adds a new matter to an in-house litigation portfolio. A run unfolds as follows.

**Loading context.** The skill first loads the practice profile, the file at `~/.claude/plugins/config/claude-for-legal/litigation-legal/CLAUDE.md`. From it come the risk calibration (triage thresholds, materiality, settlement ladder), the landscape (conflicts method, outside counsel bench) and the stakeholders to loop in. The skill also reads the portfolio log, `matters/_log.yaml`, so that it can confirm that the new matter's slug is unique.

**Asking the questions.** One uniform intake follows: identification, conflicts check, source, risk triage, materiality, outside counsel, internal owners, legal hold, key dates and initial posture.

**Passing the conflicts gate.** The run stops at the second topic if the conflicts status is `not-run`. No `matter.md`, `history.md` or log entry is created until the user chooses to run conflicts now, mark them pending with an owner and due date, or bypass them with a documented rationale.

**Naming the matter.** The skill generates the slug, a short identifier, from the matter name using lowercase, hyphens and the year.

**Writing the record.** Three outputs go under `~/.claude/plugins/config/claude-for-legal/litigation-legal/matters/`. The file `[slug]/matter.md` holds the full narrative intake, `[slug]/history.md` starts with the intake as its first entry, and `_log.yaml` receives an appended structured row.

**Confirming.** The skill tells Claude to check with the user: "Here's the row I'll write — any edits?"